An administrator at an architecture firm notices something odd in the activity log: one employee appears to have published content from a dozen design projects that belong to colleagues. She wonders whether he opened each one by hand.

The explanation may sit in one field. In the Compliance API feed (`GET /v1/compliance/activities`), the `design_project_artifact_published` activity records Claude Design content being published as a claude.ai artifact. Its optional `design_systems_migration_id`, for example "dsmg_01HX...", names the migration run that published the artifact. When that field is present, the `actor` is the member who started the run, and that person need not be the project's owner. When no migration run published the artifact, the field is omitted.

She can group the records by `design_systems_migration_id`. If all twelve share one value, a single run that this employee started published them.